**What to send the account team after approval**

"Please set this organization to internal use" is the request that an approved company makes to its account team or to support when it runs on Claude Platform on AWS or Claude Models on Google Cloud (Anthropic managed) and the organization is for internal use. Approval of the Enterprise Frontier Safeguards (EFS, beta) application comes first. Once the setting is in place on an eligible organization, that organization can use supported Covered Models under its existing Legacy zero data retention, which is the data retention exemption.